`/design-handoff` is a skill that ships with the Design plugin for Claude Cowork. It generates developer handoff specs from a design, and it is already structured to read a flow description and a component library and emit a wired, clickable HTML build. Installing the plugin is optional for prototyping. Where an admin manages plugins and Design is not available yet, the plugin step can be skipped, because an ordinary prompt asking Cowork for the prototype works without it.